**Q: If we roll back mid-conversation from Claude Opus 5.5 to Claude Opus 5, or from Claude Fable 5.1 to Claude Fable 5, what reasoning survives?**

In both rollbacks the newer model's thinking blocks, meaning its reasoning from earlier turns, go unread. Claude Opus 5 reads blocks only from itself and from Claude Opus 4.8, Claude Sonnet 5, Claude Haiku 4.5, and earlier Opus, Sonnet, and Haiku models. Claude Fable 5 and Claude Mythos 5 read blocks only from each other, Claude Mythos Preview, Claude Opus 5, and those same earlier models. Blocks outside those lists are dropped by the API for that request, unbilled and with no error. Your messages aren't changed, so leave the blocks in the history.